**Decision guide: what to hand to Junie, JetBrains' AI coding agent**

Anthropic's customer case study on JetBrains lists several situations in which Junie, integrated into JetBrains IDEs (integrated development environments), helps with daily development work.

- **If a new project has no starting point,** Junie can generate the initial scaffolding. This can help minimize "blank page syndrome," so that developers start working faster.
- **If the work is routine and spans multiple files,** Junie automates the repetitive part while developers focus on more creative aspects of development.
- **If tests are needed,** Junie writes them, runs them and corrects them automatically.

**What success rate was reported?** JetBrains' internal benchmarks showed 53%+ task completion success with Claude, and the case study said this placed it among top-tier AI coding agents. The Claude model version is not named, and the figure is not broken down by the situations above.

**Does an agent take the place of the IDE?** JetBrains' view is that autonomous coding agents are a new AI tool that complements the traditional IDE and can raise end-to-end developer productivity. Junie product leader Andrew Zakonov said: "We believe coding agents will open two doors. First, they multiply development speed and improve code quality. Second, they make coding more pleasant and fun by helping developers find better creative solutions."

Those two expectations match the company's stated mission. JetBrains, which has helped developers work efficiently since 2000, aims to make development more productive and enjoyable through tools that understand developers' work and the way they write code.